**My Claude prompt with just the schema and the question mostly works for turning English into SQL. What's an easy next improvement?**

Add a few worked examples to the prompt. The Claude Cookbook guide "Text to SQL with Claude" (published September 23, 2024) takes this step right after its basic prompt. The technique is called few-shot learning: you place pairs of natural language questions and their matching SQL in the prompt, so the model sees concrete inputs and outputs. One pair from the guide looks like this:

```
User: Who is the oldest employee?
SQL: SELECT name, age FROM employees ORDER BY age DESC LIMIT 1;
```

According to the guide, whose Python code calls `claude-sonnet-5-5` through the Claude API, examples give the model a better understanding of how to structure its responses. That can lead to more accurate and consistent SQL, especially for more complex queries.